# Briefing: the Cottages plugin for Claude

Cottages is a plugin in the Claude marketplace, listed at claude.com/marketplace/plugins/cottages under the tagline "Discover UK holiday cottages." A plugin of this kind is an add-on that a user attaches to Claude, and the Cottages page carries an "Add to Claude" link for that purpose, which opens in a new tab.

**Purpose.** The plugin is for finding a holiday cottage in the United Kingdom. Its listing asks users to say what they are looking for "in your own words," and says the plugin then shows what is available.

**Size of the catalogue.** According to the listing, results are drawn from "over 18,000 quality-checked cottages across the UK." Both the figure and the description of the properties as quality-checked are the listing's own claims.

**Continuing after the first results.** A search does not have to end with the first answer. The listing invites anyone who needs more information, or who wants to check other options, to ask further questions.

**Tools.** The listing has a Tools heading, under which it names the two tools that the plugin provides:

- `search-cottages`
- `send_feedback`

The two identifiers are punctuated differently: `search-cottages` joins its words with a hyphen, while `send_feedback` joins them with an underscore. The listing gives the names only, with no description of either tool's inputs or outputs.